Another library in Olu's project has moved to the 2.x line of the `mcp` Python package, and he worries it will clash with his agent, which defines tools in an MCP server running inside the same process through the Claude Agent SDK for Python.

Version 0.2.140 of the SDK removed that conflict. It added support for `mcp` 2.x alongside 1.x for in-process SDK MCP servers and widened the dependency to:

```
mcp>=1.23.0,<3.0.0
```

On mcp 2.x, tool cancellation on interrupt is supported, which gives Olu a further reason to move up. His annotation code needs no rewrite either: `claude_agent_sdk.ToolAnnotations` accepts hint names in both camelCase and snake_case on every mcp version. Upgrading the SDK to 0.2.140 or later lets him install mcp 2.x, or stay on 1.23.0 or a later 1.x release.